**How to Move Work Between a Phone and a Computer with Claude**

The Claude apps provide several ways to start work on one device and carry it out on another. The right method depends on the kind of work.

1. **Sign in on each device.** Conversations, projects, memory, and preferences sync across phone, desktop, and web once you are signed in. Local sessions in Claude Cowork are the exception, since they stay on-device.

2. **Hand a task to your desktop.** Pair the Claude desktop app with the Claude mobile app. After pairing, share a task from your phone and Claude can get started on it in Cowork on the desktop.

3. **Kick off a coding task from your phone.** Use Remote Control, a feature on mobile that sends tasks from your phone to the Claude Code CLI (command-line interface). It also lets you access your local dev environment or files.

4. **Bring a CLI conversation into the desktop app.** Claude Code runs directly in the Claude desktop app, and this command moves a CLI conversation there:

```
/desktop
```

Without leaving the desktop app, you can preview running servers, review local code changes, and monitor pull request status. The same Claude Code work can also continue from the web or from your phone.

Steps 2 and 3 both begin on a phone but have different destinations: pairing leads to Cowork, and Remote Control leads to the Claude Code CLI.